**Q: A colleague told me the Supermetrics plugin for Claude isn't just for ad numbers, and that it can also schedule our social posts and answer comments. Is she right?**

Yes, going by its listing. The Claude marketplace page for Supermetrics Ads & Marketing Analytics includes social media scheduling and posting, and it spells out two tasks: schedule social posts and reply to comments. These sit next to the plugin's analytics coverage, which spans advertising analytics, marketing reporting, PPC, paid social, SEO and organic social. One condition from the same listing applies across the plugin: analysis is read-only, and changes need the user's OK.